When someone who has not been allowlisted texts a Mac running the Claude Code iMessage plugin, the message is dropped under every policy; what differs is the handling. The sender may hear nothing (`allowlist`, the default, described in ACCESS.md as safe for a personal account) or may receive a pairing code (`pairing`). A third value, `disabled`, drops everything apart from the user's texts to themselves, which always get through. Running `/imessage:access policy <value>` chooses among them by setting `dmPolicy`.